**Q: I'm new to Claude Code in VS Code. What happens to the plan preview if I reject the plan, and why can't I always leave comments on it?**

Claude Code 2.1.47 (February 18, 2026) improved the VS Code plan preview in three ways that cover both of your questions. First, the preview stayed open when you rejected a plan, so that Claude could revise it. Second, commenting was enabled only when the plan was ready for review, which explains why you may be unable to comment while Claude is still working on it. Third, the preview updated automatically as Claude iterated on the plan. If your preview behaves differently, check whether your version is older than 2.1.47.